Do you have to try Anthropic's hosted service before running the agent service yourself? No. Your first session can take place on a server that you operate. The working pattern is to write an agent definition, open a session, and pass events back and forth while Claude carries out the work autonomously. That pattern is Claude Managed Agents, and the option in which you host both the service and the sandboxes is self-hosted Claude Managed Agents.